Claude Opus 3 (`claude-3-opus-20240229`) was retired on Jan 5, 2026. Claude Sonnet 3.7 (`claude-3-7-sonnet-20250219`) and Claude Haiku 3.5 (`claude-3-5-haiku-20241022`) were retired together on Feb 19, 2026. Claude Haiku 3 (`claude-3-haiku-20240307`) was retired on Apr 20, 2026. The dates cover the Claude API, Claude Platform on AWS, Claude Models on Google Cloud (Anthropic managed) and Microsoft Foundry, where these models are no longer available.